**After I archive a thread in a Claude Managed Agents session, do I just get an empty acknowledgement? I was planning a second call to fetch its token usage.**

The response already includes usage. A successful Archive Session Thread call (Managed Agents beta) returns HTTP 200 with the whole session thread object, marked `"type": "session_thread"`. Its other top-level fields are `id`, `agent`, `archived_at`, `created_at`, `parent_thread_id`, `session_id`, `stats`, `status`, `updated_at`, `usage` and `workflow_run_id`.

Several can be null. `parent_thread_id` is null for the primary thread, `stats` is null until the thread's first status transition, `usage` is null until its first idle transition, and `workflow_run_id` is null unless a workflow run created the thread.